**Retrieving fax logs in Zoom Phone: account or extension**

Fax logs in Zoom Phone can be fetched for an account or for one extension. For the account, the request is:

```
GET /phone/fax/logs
```

For an extension, the extension's ID goes into the path:

```
GET /phone/extension/{extensionId}/fax/logs
```

The Phone API reference shipped with the Zoom plugin in anthropics/knowledge-work-plugins gives the account call the operation ID `GetAccount'sFaxLogs` and the extension call the operation ID `Getuser'sfaxlogs`.